While waiting to hear back about a blocked renewal, an engineer at a ski-rental booking tool asks whether the countdown on her security sign-off is paused, and whether letting it lapse would unblock her.

Neither happens on the Security posture page in claude.ai. Her sign-off is an attestation with an end date, and the page refused the renewal because of its comment. A refused renewal leaves the end date where it was, so the date arrives on schedule and the attestation ends.

Ending does not erase it: Anthropic goes on storing both the attestation and its comment. The refusal also outlasts the end date. This holds for the message about a comment the organization cannot see and for the message about a comment that couldn't be loaded. Clearing, unlike expiry, would delete the comment for good.